**Reading where a mounted S3 folder lives and what it is for**

After creating a Managed Agents session (beta) on Amazon Bedrock, you can check a mounted folder's sandbox location, its bucket's Region, whether it receives finished work, what it contains and how the agent should treat it. The last two come back as null when nothing was set. All five sit on the `s3_mount` resource as `mount_path`, `region`, `is_output`, `description` and `instructions`. This excerpt shows a folder with no instructions:

```json
"mount_path": "/mnt/outputs",
"region": "us-east-1",
"is_output": true,
"description": "The finished claim report",
"instructions": null
```